**Q: Zoom Contact Center SDK on Android: what's the manager class called?**

It is `ZoomCCInterface`. The `contact-center/android` skill in the partner-built Zoom plugin (in Anthropic's anthropics/knowledge-work-plugins repository) names `ZoomCCInterface` as the SDK manager for the Zoom Contact Center SDK for Android, placing it first in its summary of the SDK surface. The same summary goes on to list the channel services for chat, video, ZVA and scheduled callback, and then campaign support.

The manager is distinct from `ZoomCCItem`, another name in the same SDK, which defines a channel and its identifiers. The manager's name also appears in one of the skill's trigger phrases, "zoomccinterface android".